**Q: One of our engineers is in two groups, and each has a shared budget on Claude Enterprise. Which one gets charged, and can I change it?**

With pooled group budgets (shared monthly amounts, in beta on Claude Enterprise plans), the largest pooled budget pays first by default. Once it's used up, the next largest with usage remaining pays.

To choose the order yourself:

1. Go to Organization settings > Usage.
2. In the Pooled budget priority card, select "Custom order."
3. Arrange the groups with the arrows, putting the most specific team first.
4. Click "Save order."

From then on, the first pooled budget in your list that still has budget remaining is the one that pays.